Michael Carpenter, Director of Product at Twilio, offers several pieces of advice for a first serious Claude Code project. Document what burns you and automate what you forget. Build the flywheel, meaning the system that captures knowledge, before you need it, since that system has to be lower-friction than the discipline it replaces. He also says to "graduate trust with evidence, not hope": start supervised and increase autonomy one step at a time.